**Two logs, one command, on a Compose stack**

After a restart, the agent behind a bike-repair shop's parts-lookup tool isn't answering. Its developer runs everything with Docker Compose and has been inspecting containers one by one, unsure which output matters.

Self-hosted Claude Managed Agents writes two logs that split the timeline. The migration log covers the database schema change, which runs before the servers start. The server log covers whatever happens afterward.

On Docker Compose, a single command prints both. Run it in the Compose directory, meaning the folder that contains `docker-compose.yml`:

```bash
docker compose logs migrate cma-server
```

An error in the migration output points to the schema change that precedes startup. If that part is clean, the developer reads on into the server output for what went wrong later.